The enumeration phase of asset-comps, a skill in Anthropic's anthropics/life-sciences repository, records a fixed set of details for each competitor of the subject asset (the drug being analyzed). These are the drug name (generic, plus brand if applicable), the company or sponsor, the target and mechanism class, a category, and the development stage. Stage is given for the subject asset's indication and the region it applies to, together with its source. Any higher stage in another indication or region goes in a separate record, so a drug marketed elsewhere but in Phase II in the subject's indication and region reads as Phase II.